"Tidy up my vacation pictures," a user tells a photo-library assistant. Immediately an indicator shows that albums are being scanned, with no word about the plan. Testers say the silence makes them nervous, and the developer considers hard-coding a generic "Working on it" banner.

The assistant runs on Claude Fable 5.2 through the Claude API. That model might make its first tool call without saying what it is about to do. The remedy is to ask in the prompt for an opening line, a brief statement to the user before the tool work begins. The developer could write:

```text
Before your first tool call, tell the user in one sentence what you are about to do.
```

Claude Fable 5.2 also sometimes writes few progress updates during long runs of tool calls, so ask for regular updates in the same prompt. The model's prompting guide covers this under "Keep users informed during long turns".